An instructor preparing a lesson on browser automation needs an example of a script that can tell when a web app has finished a long job. The `drive.py` script in the `verify` skill of Anthropic's computer use demo, in the claude-quickstarts repository, provides one.

The script watches Streamlit's status widget, which is present while the Streamlit script, and so the demo's sampling loop, is running:

```python
while time.time() < deadline:
    running = page.locator("[data-testid='stStatusWidget']").count() > 0
    msgs = page.locator("[data-testid='stChatMessage']").count()
    log(f"running={running} chat_messages={msgs}")
    if not running and msgs >= 2:
        time.sleep(4)
        if page.locator("[data-testid='stStatusWidget']").count() == 0:
            break
    time.sleep(5)
```

Waiting ends when the widget is gone, at least two chat messages exist, and the widget is still absent on a recheck four seconds later. Otherwise it ends when the deadline passes, 180 seconds by default, and the script goes on to capture its output.